**Q: While Claude is thinking, my Ruby app just shows a spinner. Can I get some sense of how many tokens the thinking has used while the response is still streaming?**

Yes, through a beta. Version 1.43.0 of the Anthropic Ruby SDK, released on 2026-05-21, added support for the thinking-token-count beta. It provides estimated tokens in thinking block deltas, which are the incremental pieces of a thinking block that arrive during streaming.

Two limits apply. The figures are estimates rather than exact counts, and they come in streamed deltas, so the feature concerns streaming responses. You need version 1.43.0 or later of the Ruby SDK to have this support.